Prometheus metrics on a self-hosted Claude Managed Agents server have no credential check, so the listening address decides who can read them. This setting, with no address given, keeps the endpoint on `localhost:9464`, where only the same machine can reach it:

```
OTEL_METRICS_EXPORTER=prometheus
```

Turning the endpoint on through the server Helm chart is more exposed. It then listens on port 9464 of every server pod, and anything with a route to a pod's address can connect unless a NetworkPolicy blocks that traffic.